A product manager at a software company was not a programmer but wanted to automate a weekly chore of gathering numbers and drafting a status report, and she assumed Anthropic's coding tool was a separate purchase reserved for the engineering team. On the Claude Team plan it is not separate. Anthropic states that Claude Code is included with every Team seat, standard or premium, and names both audiences: developers shipping features and product managers automating workflows. So she already had Claude Code through her standard seat, which cost $20 per month with the annual discount or $25 monthly under the January 28, 2026 pricing, and the developers on premium seats had it as well. No seat upgrade was needed to get Claude Code.